The Model Context Protocol (MCP) SDK tier system sorts SDKs into three levels: Tier 1 (Fully Supported), Tier 2 (Commitment to Full Support) and Tier 3 (Experimental). The tiers were adopted by SEP-1730, a Specification Enhancement Proposal (SEP), and changes to them are made through a Process SEP. Operating the tiers is the job of the MCP SDK Working Group. The tier that each SDK currently holds is listed on the MCP SDKs page.